`filename` and `size_bytes` show up in two places in the Claude Files API TypeScript SDK: on each item that `client.files.list()` yields, and on the object that `client.files.retrieveMetadata()` returns. `size_bytes` gives the file's size measured in bytes. These methods need SDK 0.119.0 or later and are called with no beta header. The Files API isn't offered through Amazon Bedrock or Google Vertex AI.

```typescript
import Anthropic from "@anthropic-ai/sdk";

const client = new Anthropic();
for await (const f of client.files.list()) {
  console.log(f.filename, f.size_bytes);
}
const meta = await client.files.retrieveMetadata("file_011CNha8iCJcU1wXNR6q4V8w");
console.log(meta.filename, meta.size_bytes);
```